A developer's spreadsheet-automation agent gets second opinions through a home-made function. The working model writes a summary of its progress, and the application passes that text to a smarter model. The summaries often drop the error message that mattered.

The advisor tool in the Claude Messages API (beta, header `advisor-tool-2026-03-01`) removes the summary step. A call to it takes no parameters. When the executor, the model doing the task, calls `advisor()`, its conversation history is forwarded to the advisor model automatically, including the task, every tool call and every result. Setup is one entry in the request's `tools`, shown in Python:

```python
tools = [
    {"type": "advisor_20260301", "name": "advisor", "model": "claude-opus-5-6"}
]
```

Anthropic runs the advisor server-side. Its guidance comes back in an `advisor_tool_result` block, and the executor continues with that advice.